**Drawing a line between small jobs and large ones**

Every agent in a workflow run uses tokens, so runs are best kept for tasks that need them. With dynamic workflows enabled in the Claude Managed Agents beta (not available on Amazon Bedrock), the agent is the one that chooses when to start such a background multi-agent run. You can steer it by naming both the large tasks and the small ones it should do alone: "When you're asked to review more than a few contracts, start a workflow run that reads them in parallel and combines the findings. Review one or two contracts yourself, without a run." Instructions like this go in the agent's system prompt.